TATs, short for Tool/Tenant Access Tokens, is the former internal name for vaults in Claude Managed Agents (beta). A vault is the store for credentials that Anthropic manages and injects on an agent's behalf after a request leaves the sandbox, such as OAuth tokens for MCP servers. The API uses the current name: vaults are created with `client.beta.vaults.create(...)` and attached to a session through `vault_ids`.